Users of a recipe assistant often walk away to chop vegetables and return ten minutes later. The app has a long system prompt, and its developer wants that text stored again after such pauses. With prompt caching in the Claude Messages API, a system message can be evicted from the cache after more than 5 minutes without use. The multi-turn pattern handles this by putting `cache_control` on the system message as well as on the final block of the final message. If the system message was evicted, the next request adds it back. A Python SDK call looks like this:

```python
response = client.messages.create(
    model="claude-opus-5-6",
    max_tokens=1024,
    system=[
        {
            "type": "text",
            "text": "...long system prompt",
            "cache_control": {"type": "ephemeral"},
        }
    ],
    messages=[
        # ...conversation so far
        {
            "role": "user",
            "content": [
                {
                    "type": "text",
                    "text": "The onions are done. What next?",
                    "cache_control": {"type": "ephemeral"},
                }
            ],
        },
    ],
)
```